**The `forceLoginMethod` setting in Claude Code**

`forceLoginMethod` is a Claude Code setting that bypasses the login selection screen. It was added in Claude Code 1.0.32, which was released on June 24, 2025. Because the setting first appeared in that version, it is worth checking an installation with `claude --version` before relying on it.